The grant-writing assistant at a community theater already works. It was built on a previous Claude version, and the contractor who maintains it now wants it running on a current model. She is unsure which part of the Claude Platform documentation addresses someone with an existing application.

The migration guides are written for this position. Their audience is developers whose applications use previous Claude versions and who want to switch to the latest Claude models.

Using them starts with choosing where the application is headed. For Claude Opus 5.6, Claude Sonnet 5.6 or Claude Haiku 5.5, she opens the guide named after that model. For Claude Fable 5.2 or Claude Mythos 5.2, she opens the guide that those two share. If she has yet to settle on a destination, the Models overview provides performance comparisons, and support can be contacted about any issue during the migration.